`ant messages create <<'YAML'` opens a request written in YAML for the `ant` CLI, and it supports JSON outputs, the Claude Platform feature that formats a response to a schema. The YAML sets `model`, `max_tokens` and `messages`, then adds `output_config.format` with `type: json_schema` and a `schema`. Look for the JSON in the text content block of the response.

```bash
ant messages create <<'YAML'
model: claude-opus-5-6
max_tokens: 1024
messages:
  - role: user
    content: John Smith is interested in our Enterprise plan. Extract the name and plan.
output_config:
  format:
    type: json_schema
    schema:
      type: object
      properties:
        name: {type: string}
        plan_interest: {type: string}
      required: [name, plan_interest]
      additionalProperties: false
YAML
```